Every network interface on the host carries the `/healthz` and `/metrics` listener of a Claude Code self-hosted runner by default. To keep those two endpoints on the loopback address `127.0.0.1` alone, start the runner with `--health-host 127.0.0.1` on Claude Code v2.1.341 or newer. It must go on the command line, since no environment variable corresponds to it. Runners execute Claude Code cloud sessions on your own machines under self-hosted environments, available in public beta to Team and Enterprise plans.